**We use Claude Models on Google Cloud (Anthropic managed). How do I switch on the Compliance API and pull activity events?**

With the `roles/claude.admin` IAM role, open the Claude Console from the Google Cloud console. Then go to the Compliance page and turn on the **Compliance API** toggle. That finishes setup, since this kind of organization creates neither a Compliance Access Key nor an Admin API key. To read the Compliance API's Activity Feed, send requests with Google Cloud credentials. Build the request URL from the base URL without the workspace, and append this path to it:

```
/v1/compliance/activities
```

Take care to start from the form of the base URL that leaves out the workspace.